**When the refusal has no error name**

An escape-room hint generator switches on the `error` string of each failed call to `auth.claude.com`. During an outage, the replies had no such string.

The pushed authorization request (PAR) and token endpoints of Claude Platform OAuth (beta) usually send JSON errors, but not always. Rate limiting, an outage, an unknown `grant_type`, or a parameter that's too long produces another format, which might not be JSON. Without a string `error`, the app decides by status and takes the first rule that fits, as in this Python sketch:

```python
def action(status, is_refresh):
    if is_refresh:
        return "refresh-failure handling"  # any status
    if status == 501:
        return "don't retry"  # Anthropic turned the endpoint off
    if status == 429 or 500 <= status <= 599:
        return "retry with backoff"
    return "fault in the request"
```

Order matters: `501` is checked before the general `5xx` rule. Retries wait at least as long as any `retry-after` header says.